# Lecture Notes: How a SPIFFE Trust Domain Comes to Speak OIDC for the Claude API

**1. The name.** Under SPIFFE, each workload has a stable URI, its SPIFFE ID, written `spiffe://<trust-domain>/<path>`.

**2. The token.** SPIRE, the open-source reference implementation of SPIFFE, hands that identity out on demand through the Workload API. The result is a JWT-SVID. Nothing about its format is exotic: it is a signed JSON Web Token (JWT), and its `sub` claim holds the SPIFFE ID.

**3. The bridge.** An outside verifier needs the keys behind the signature. The SPIRE OIDC Discovery Provider, a standalone helper, supplies them in standard OIDC form by publishing two things:

- `/.well-known/openid-configuration`
- a JSON Web Key Set (JWKS) endpoint for the trust domain's JWT signing keys

While this helper runs, a JWT-SVID validates the way any other OIDC token does.

**4. The Anthropic side.** Workload Identity Federation (WIF) is the Claude API feature that accepts such tokens. For a trust domain served by the discovery provider, two records have to exist before a token is exchanged. The first is a federation issuer, which registers the discovery URL. The second is a federation rule, which matches the SPIFFE ID of the workload.

**5. The exchange.** The workload then presents its JWT-SVID to Anthropic's token-exchange endpoint.

**Exam trap.** SPIFFE identities also come as X.509-SVIDs. WIF does not take them. A workload that holds only an X.509-SVID must obtain a JWT-SVID before it can authenticate to the Claude API.

**Review prompt.** Match each item to its role: the SPIFFE ID names the workload, the discovery provider publishes the keys, the federation issuer records the discovery URL, and the federation rule matches the workload.